**Enforcing the `mcp:tools` scope in a C# MCP server**

Making a scope mandatory in a C# Model Context Protocol (MCP) server calls for a named ASP.NET Core authorization policy. This one needs an authenticated user and splits each `scope` claim on spaces to look for `mcp:tools`:

```csharp
builder.Services.AddAuthorizationBuilder()
    .AddPolicy("mcp:tools", policy => policy
        .RequireAuthenticatedUser()
        .RequireAssertion(context => context.User.FindAll("scope")
            .SelectMany(claim => claim.Value.Split(' '))
            .Contains("mcp:tools")));
```

After `app.UseAuthentication()` and `app.UseAuthorization()`, attach it to the MCP path with `app.MapMcp(mcpPath).RequireAuthorization("mcp:tools")`. Leaving out the policy name is a mistake here, since bare `RequireAuthorization()` is satisfied by every valid token.